**Two levels of data in a TRES transaction: a comparison**

To draw a flow diagram of a transaction's asset movements and then explain it in plain English, the `tres-tx-story` skill of the TRES Finance plugin for Claude Code reads a fetched transaction at two levels. The upper level describes the transaction as a whole. The lower level is the `children[]` list, in which each entry is a sub-transaction standing for one individual token movement.

| Question | Whole transaction | Each entry in `children[]` |
|---|---|---|
| Who is involved? | `fromAddress` / `toAddress`, the top-level sender and receiver | `sender.identifier` / `recipient.identifier`, the counterparties, and `belongsTo.name`, the internal wallet |
| What kind of event is it? | `classification.activity` plus `.action`, the TRES label | `type`, such as GAS or TOKEN_TRANSFER |

Some fields that the skill extracts describe only the whole transaction. These are `identifier` for the hash, `platform` for the blockchain (for example ETHEREUM or SOLANA), `timestamp`, `success`, `decodedFunctionName` for the smart-contract function that was called, and `contract.contractName` for any contract involved.

Quantities are read from the children. There, `asset.assetClass.symbol` gives the token symbol, such as ETH or USDC, `amount` gives the quantity moved, and `fiatValue` gives the USD equivalent. Direction is recorded in its own field, `balanceFactor`, where a value of `1` marks an inflow and a value of `-1` marks an outflow. A child with symbol USDC and a `balanceFactor` of `-1` is therefore an outgoing movement of USDC.